An app learns that a Zoom RTMS media stream has begun through a webhook, and the event name tells it which product is involved. According to the RTMS lifecycle document in the Zoom plugin for Claude (anthropics/knowledge-work-plugins), a Video SDK session produces `session.rtms_started`, a webinar produces `webinar.rtms_started`, and an ordinary meeting produces `meeting.rtms_started`. The Video SDK event uses the prefix `session`, while the other two prefixes match their product names.